A calendar reminder to renew a certificate by hand is the workaround proposed at a catering marketplace after its Claude Enterprise MCP tunnel's server certificate expired. The developer has just completed a manual renewal and doesn't want a repeat.

When the tunnel's setup component issues the server certificate, there is already a daily renewal. An expiry points to something that stopped it, and the last step of the repair is to correct whatever blocked the daily renewal or the manual run.

On Helm, the developer reads the logs of the failed Jobs from the `mcp-tunnel-cert-renew` CronJob and checks the `cert-renew` rule in the egress policy. On Docker Compose, the thing to check is the renewal schedule. If the marketplace issued the certificate itself, it would renew its own server certificate instead.